To save a day of work, contractor Aisha Karimi planned to have her server hand Claude Desktop the activation link of the client's identity vendor, so that employees would approve their login on the vendor's page.

Claude Desktop's device-code bootstrap mode does not allow that shortcut. In this mode the bootstrap server, which returns per-user configuration, is also the authorization server, and a `POST` to its `device_authorization_endpoint` returns:

```json
{
  "device_code": "EXAMPLE-DEVICE-CODE-OPAQUE-TO-CLIENT",
  "user_code": "ABCD-EFGH",
  "verification_uri": "https://YOUR_BOOTSTRAP_HOST/activate",
  "verification_uri_complete": "https://YOUR_BOOTSTRAP_HOST/activate?user_code=ABCD-EFGH",
  "interval": 5,
  "expires_in": 600
}
```

The app opens the verification URL in the user's browser and displays the user code. Both `verification_uri` and `verification_uri_complete` must share the origin of `bootstrapUrl`. Aisha therefore hosts her own activation page on the bootstrap host and federates to the vendor behind it, without returning the upstream provider's URL directly.